**Scoped reads with a container's `ref`**

The `ref` parameter of `read_page`, in Claude's browser use tool (`browser_toolset_20260801`), limits a read to one container's subtree, which helps on large pages. `filter: "interactive"` is the other way to narrow it.

```json
{ "ref": "ref_2" }
```

Reading the accessibility tree before capturing an image often costs fewer input tokens on a typical page and produces element references that are immediately usable as targets. `screenshot` remains the correct observation whenever visual layout, images or rendering state matter.